**Q: Pulling the actual content of a skill version in Go. Which method, and what struct do I get?**

The method is `client.Beta.Skills.Versions.Download`, and you don't get an SDK struct. This beta call in the Anthropic Go SDK returns a raw `*http.Response` rather than a typed object such as `*anthropic.BetaSkillVersion`. Its arguments are a context, the `version` string (not the skill ID) and an `anthropic.BetaSkillVersionDownloadParams` value, and the request it makes is GET /v1/skills/{skill_id}/versions/{version}/content. Treat the result like any response from Go's `net/http` package by reading the body and closing it:

```go
// dlParams is your anthropic.BetaSkillVersionDownloadParams
resp, err := client.Beta.Skills.Versions.Download(ctx, version, dlParams)
if err != nil {
	return err
}
defer resp.Body.Close()
content, err := io.ReadAll(resp.Body)
if err != nil {
	return err
}
_ = content
```